# A scratch folder named by the uploader

A brewery's developer writes each upload to `/scratch/` under its reported name and sizes a buffer from its reported length. Both values come from a file frame, the request that Inference hooks (Claude Enterprise only) sends to an organization's AI security server before a covered upload is stored. File checks are in beta.

Neither value is trustworthy. The caller can choose `file_name`, and Anthropic can also clean or shorten it. The caller can influence `media_type` and `size_bytes`, and none of the three has to match the file. The bytes in `content.data` are what the caller sent, unchecked, so they can be malformed or built to harm a parser.

In Python, measure the decoded bytes, pick your own path, and hand the result to a parser as hostile input:

```python
import base64, tempfile

raw = base64.b64decode(frame["file"]["content"]["data"])  # content type "base64"
actual_size = len(raw)
with tempfile.NamedTemporaryFile() as scratch:
    scratch.write(raw)
```